Opening a code host so that an agent can download from it also lets the agent push to it, and opening a registry for installs also permits publish requests. Any credential that the command provides goes along with such uploads. Only Go's module services, `proxy.golang.org` among them, behave differently, taking just some `GET` and `HEAD` requests under `limited` networking. The reason is the access model of Claude Managed Agents (beta) cloud environments, which decide by host and do not distinguish between operations such as reading and uploading.